Two camera windows should appear side by side in an interview tool that Priya maintains for a recruiting agency. Her code requests both streams back to back, and a failure notice comes back with reason 6.

In the Zoom Video SDK for Windows, the notice is the `onVideoCanvasSubscribeFail` callback, and reason 6 is TooFrequentCall. The Zoom plugin's troubleshooting guide in Anthropic's knowledge-work-plugins repository explains that subscribe is being called too frequently. Its fix is to add a delay between successive `subscribeWithView` calls, the method that subscribes a video canvas to a window handle:

```cpp
canvas->subscribeWithView(hwnd1, ...);
Sleep(200);  // Add delay
canvas->subscribeWithView(hwnd2, ...);
```

With `Sleep(200)` placed between the two calls, the second subscription no longer follows immediately after the first.